**Does a social post drafted through Claude go live at once?**

Immediate publication requires explicit confirmation from the user, according to one social media scheduler's entry on Claude's marketplace; without that confirmation, nothing goes live immediately. Each draft arrives in the scheduler first, accompanied by a realistic preview that shows exactly how it will look when live, so the user can review it, polish it, and publish it. The entry describing this workflow is the one for Typefully.